**Worked example: finding per-user tokens and per-user cost**

An administrator wants two lists for the same date range: how many tokens each person in the organization used, and how much each person's usage cost. The beta organization Analytics API on the Claude platform has one endpoint for each list.

**Step 1: tokens per user.** The administrator calls Get Per-User Token Usage, which returns per-user token usage across a date range.

```
GET /v1/organizations/analytics/user_usage_report
```

**Step 2: dollars per user.** For the second list, the operation is Get Per-User Cost. Its result is per-user cost across a date range, stated in USD.

```
GET /v1/organizations/analytics/user_cost_report
```

**Step 3: check the status of each endpoint.** Both per-user endpoints are marked Legacy in Anthropic's API reference. They are two of four report endpoints with that label. The remaining two, `usage_report` and `cost_report`, have the same names without the `user_` prefix. The administrator notes that `/v1/organizations/analytics/cost`, the endpoint that breaks cost out by dimension, is not among the four and has no Legacy label.

One mistake to avoid in this task is dropping the prefix. A request to `cost_report` instead of `user_cost_report` reaches a different endpoint, one that reports cost over time, and the same holds for `usage_report` in place of `user_usage_report`. The `user_` prefix is what selects the per-user report in both cases.